**Design note: reviewing an organization's connector setup in Claude**

*Scope.* This note covers connectors, the links that let Claude use outside services, on Team and Enterprise plans. It records what an Owner may find already in place and two organization-level choices.

*Starting state.* The connector list may not be empty, even if no one has added anything. Many new organizations begin with some connectors enabled, among them Slack, Gmail, Google Calendar and Google Drive. HIPAA-ready and K-12 education organizations are the exception and don't start with these. Older organizations can also hold connectors they didn't choose: in November 2026, Anthropic added connectors to some existing Team organizations. A review therefore begins at Organization settings > Connectors, which shows what the organization has and is also where a connector is removed.

*Choice one: how members gain access.* An enabled connector is available to the team, yet each person must normally authenticate before using it. Auto-connect replaces that per-person step. With it, the connector is authorized once for the entire organization, and members inherit access automatically the first time they log in. It is available for both Team and Enterprise plans on Claude.

*Choice two: whether outside accounts may connect.* Enterprise plans add a control that faces outward. Owners and Primary Owners can prevent services on the organization's verified domains from being connected to Claude accounts that sit outside the organization.

*Summary by plan.*

| Item | Plan |
|---|---|
| Auto-connect | Team and Enterprise |
| Verified-domain restriction | Enterprise |
| Connectors added in November 2026 | Some existing Team organizations |